**Q: I've heard that wildcards in Claude Code's sandbox `denyWrite` list don't work on Linux. True?**

True, and the same holds on WSL2. On both, Claude Code skips a `denyWrite` entry that contains a wildcard, so each path has to be spelled out there. The full key is `sandbox.filesystem.denyWrite`, the list of paths that sandboxed commands are denied from writing to.

The HIPAA settings example in the anthropics/claude-code repository raises this in its step on extending the deny lists with your computers' other shells, `PATH` directories and secrets. If a copy of the settings is bound for Linux or WSL2, write those additions as explicit paths instead of patterns. The example refers readers to "Sandbox path prefixes" for details.